# Glossary: the parts of a tool defined inside a Claude message

These terms belong to mid-conversation tool changes in the Claude Messages API. Defining a tool in a message is in beta and needs the `inline-tools-2026-09-15` header, which the Claude API, Claude Platform on AWS, Claude Models on Google Cloud (Anthropic managed) and Microsoft Foundry accept. It works on the models that support mid-conversation system messages, such as `claude-opus-5-6`.

**Mid-conversation system message.** An entry with `role: "system"` appended to `messages`. It can bring in a tool that nobody foresaw at the first request while the `tools` array stays unedited.

**`tool_addition`.** The content block in that message that offers a tool to the model from its position onward.

**By value.** The block holds the whole tool instead of a name. Its `tool` object has `type` set to `tool_definition`, and the tool sits under `definition`:

```json
{"type": "tool_addition", "tool": {"type": "tool_definition", "definition": {
  "name": "db_query",
  "description": "Run a read-only SQL query against the analytics database.",
  "input_schema": {"type": "object", "properties": {"sql": {"type": "string"}}, "required": ["sql"]}
}}}
```

**`definition`.** Whatever could be written as a `tools` entry, such as a custom tool, an Anthropic-defined client tool or an Anthropic-defined server tool. Its usual configuration comes along, including `cache_control` and `defer_loading`. The computer use and browser use tools are the exception during the beta: defining them in a message returns a 400 error that says so.

**By reference.** The block names a tool already declared in `tools`, as in `{"type": "tool_reference", "name": "get_weather"}`. Computer use and browser use are added this way.

**Deferred tool.** A tool declared with `defer_loading: true`, withheld until a `tool_addition` block surfaces it. A tool known at the first request belongs in `tools`, deferred if the model shouldn't see it yet. By-value definitions are meant only for tools that are unknown at that point or that change later.